**I got `Trigger` wrapped properly, and now I'm hunting for the matching union types for `Keep` and `ClearAtLeast` in Go. What are they called?**

You can stop looking, because those two fields take no union wrapper. On the Anthropic Go SDK's `BetaClearToolUses20250919EditParam`, the beta edit that clears old tool results from a Claude conversation, `Trigger` is the union, while `Keep` and `ClearAtLeast` accept plain structs. Assign them by value, with no `Of...` field and no pointer:

```go
&anthropic.BetaClearToolUses20250919EditParam{
    Trigger:      anthropic.BetaClearToolUses20250919EditTriggerUnionParam{OfInputTokens: &anthropic.BetaInputTokensTriggerParam{Value: 30000}},
    Keep:         anthropic.BetaToolUsesKeepParam{Value: 3},
    ClearAtLeast: anthropic.BetaInputTokensClearAtLeastParam{Value: 5000},
}
```

`Keep` uses `BetaToolUsesKeepParam`, and `ClearAtLeast` uses `BetaInputTokensClearAtLeastParam`. Remember that this edit requires the `context-management-2025-06-27` beta, not `compact-2026-01-12`, and is sent with `client.Beta.Messages.New`.